**Which security setting deserves attention first?**

With limited time to harden an agent, begin by deciding where it runs, then limit its network, then keep its credentials in vaults. After those three come the web tool restrictions, approval of risky actions, and trimming the agent to the fewest tools. Every step either narrows what the agent can reach and do or guards your Claude API credentials. This most-important-first sequence is how Anthropic arranges its guide to securing a Claude Managed Agents deployment, a beta feature.